**Check your runtime before copying a Node constraint**

Many deployment environments do not need a Node requirement as strict as `>=24`, in the view of the Zoom plugin's Scribe samples validation. For that reason the reference tells developers of Zoom Scribe integrations to confirm their own runtime first rather than carry the version limit over as is. The `>=24` assumption belongs to Zoom's official sample, zoom/scribe-quickstart.